A Python client for Claude Managed Agents (beta) that serves a custom tool opens the stream first, sends the user's message within it, and then reads events until the turn ends. An idle event alone does not end this loop: `event.stop_reason` has to be present, with type `"end_turn"`. Along the way it shows agent text and answers tool requests, all over `client.beta.sessions.events.stream`.

```python
with client.beta.sessions.events.stream(session.id) as stream:
    client.beta.sessions.events.send(
        session.id,
        events=[{"type": "user.message", "content": [{"type": "text", "text": "What's the weather in Tokyo?"}]}],
    )
    for event in stream:
        if event.type == "agent.message":
            print("".join(b.text for b in event.content if b.type == "text"))
        elif event.type == "agent.custom_tool_use":
            result = get_weather(**event.input)
            client.beta.sessions.events.send(
                session.id,
                events=[{
                    "type": "user.custom_tool_result",
                    "custom_tool_use_id": event.id,
                    "content": [{"type": "text", "text": result}],
                }],
            )
        elif event.type == "session.status_idle":
            if event.stop_reason and event.stop_reason.type == "end_turn":
                break
```